**Which usage number should I log around a Claude model swap?**

*Swapped models last week. Per-request cost is higher. My dashboard only has total output tokens. What am I missing?*

Log `usage.output_tokens_details.thinking_tokens` from the Claude API response. It shows how much of the output went to thinking, the reasoning that Claude does before answering, which is billed as output. In a response it sits here:

```text
usage
  output_tokens_details
    thinking_tokens
```

Compare that figure before and after. A jump is expected when you move from a model where thinking is off by default to a Claude 5 or later model, because those think by default. The fix is to lower effort. After lowering it, read the same field again to see how the thinking count changed.